**A new result, a dropped response and a wait answer already in place**

The application answered Claude's `wait` call, got back an empty response, and chose not to keep it in `messages`. A deployment started by an async tool call now reports output. Since the conversation still ends with the previous `user` message, the output is placed there, as a new block when nothing in the message belongs to that call. The wait answer stays, because it records how that wait ended. The Claude API handling is the same after any left-out response, including one that `max_tokens` truncated during a tool call.